**Claude Code Base Action on Bedrock: cross-region inference profiles**

When the Claude Code Base Action (`anthropics/claude-code-base-action`), the GitHub Action that runs Claude Code in workflows, is used with Amazon Bedrock, Bedrock automatically applies cross-region inference profiles to certain models. An inference profile of this kind spans more than one AWS region. For any model that uses one, you must request access to the Claude models in every region the profile uses, and that access must be granted.